**`previews.get` for deltas, `previews.pop` for the record**

`previews.get` and `previews.pop` give a Python preview map different behavior for the two text-bearing events in Claude Managed Agents (beta). With `get`, the entry stays in place for further `event_delta` fragments. With `pop`, it is removed, so the buffered `agent.message` replaces and closes the preview.

```python
# event_delta
preview = accumulate_managed_agents_event(previews.get(event.event_id), event)

# agent.message
preview = accumulate_managed_agents_event(previews.pop(event.id, None), event)
```

Either result is read with `"".join(block.text for block in preview.content)`. For a delta, check first that `preview` is not `None`.